**What can my client send into a Claude Managed Agents session?**

*I want to kick off a task, nudge the agent later, and sometimes add background that isn't really a user turn.*

Claude Managed Agents (beta) gives you two kinds of outgoing events, and together they cover all three cases. The `user.*` family starts a session and steers it as the work progresses. `user.message` is one member, so it handles both the first task and later direction. For the background material, send a `system.message` event, which appends system-level context to the session. These are the events that travel from you to the agent; the session reports back with its own event types.